**Coming from Java: where's my typed input in C#?**

*The Claude Java SDK hands my tool lambda a parsed object, so I write `input.location`. I expected the C# `BetaRunnableTool` to behave identically.*

The documented C# pattern works differently. In the C# tool runner (beta), the `Run` delegate that executes when Claude calls the tool is written `(toolUse, _) => { ... }` and gets no typed input object. You fetch each argument by its key from `toolUse.Input`, then convert it with `.GetString()` for text or `.GetDouble()` for numbers. The result goes back as a string through `Task.FromResult<BetaToolResultBlockParamContent>(...)`.

```csharp
Run = (toolUse, _) =>
{
    var item = toolUse.Input["item"].GetString();
    var weight = toolUse.Input["weight"].GetDouble();
    return Task.FromResult<BetaToolResultBlockParamContent>(
        $"{item} weighs {weight} kg"
    );
},
```

The keys are the parameter names from the tool's `InputSchema`.